A brittle homegrown harness, hard to maintain and slow to extend, was what led the cloud consultancy Caylent to rewrite its agentic delivery system. The original custom orchestration code had shown that the concept worked, yet it held further development back. For the rebuild, the team took on the agent loop and tool infrastructure behind Claude Code by moving Caylent Accelerate onto the Claude Agent SDK.